**Q: I'm writing my first Claude Code mod and want to add a line to the transcript with `$.ui.place`. It asks for an `id`. Do I get that from Claude Code somewhere?**

No, you make it up. The `id` is your own name for the row, the line your mod adds to the terminal transcript. Something descriptive such as `build-status` works:

```javascript
await $.ui.place({ id: 'build-status' })
```

Two rules apply. The name can be 1 to 64 characters long, made of letters, digits, `_`, or `-`, so `build status` with a space doesn't fit. And each row your mod has in the transcript needs its own `id`, so a mod showing a build row and a test row would use two names, such as `build-status` and `test-status`. You need Claude Code v2.1.314 or later for `$.ui.place`.